A team lead, Aisha, shares an internal Claude Code plugin with a dozen colleagues. Two things bother her: people browsing their plugins ask her what this one does, and she wants everyone to stay on one release until she decides to move them forward.

Two fields in the plugin's manifest, the `plugin.json` file in `.claude-plugin/`, handle this. The `description` field is the text users see for the plugin in `/plugin`. The `version` field keeps users on that version until the author changes it.

```json
{
  "name": "my-plugin",
  "version": "1.0.0",
  "description": "Review, formatting, and database tools for this team"
}
```

With this file, colleagues who open `/plugin` read "Review, formatting, and database tools for this team", and they remain on `1.0.0` until Aisha edits that value. Both fields are optional, since `name` is the only required one.